Including `clear_thinking_20251015` with an explicit `keep` value is the recommended practice for code that runs across multiple Claude model classes. The strategy, part of the beta context editing feature, overrides the per-model default for preserving earlier thinking. Those defaults are not uniform: Claude Sonnet 4.6 keeps all prior thinking, for instance, while Claude Haiku 4.5 keeps thinking only for the turn in progress. Setting `keep` removes the dependence on which model handles the request.